**Q: I scheduled a Claude Cowork task that writes drafts to a folder on my laptop. I can quit the app and let the laptop sleep, since it's scheduled, correct?**

Not when the task uses a folder on your computer. For a Claude Cowork scheduled task to work with a local folder, the computer has to be on and awake, and the Claude desktop app has to be open, so that Claude can access the folder. If your task runs every weekday at 9am and writes an incident review draft to a local path such as `Support/Incidents/<incident-id>/customer-review.md`, make sure the laptop is on, awake and running the Claude desktop app for that run.